**Questions and Answers on the Close MCP Server for Claude**

*What is the Close MCP server?*
According to its listing in the Claude marketplace, it is a secure, standardized interface through which Claude directly accesses and interacts with data in Close CRM. MCP is short for Model Context Protocol, which the server uses to connect Close to Claude.

*What role does Close play once it is connected?*
The listing says that Claude can use Close "as a trusted system of record."

*Does connecting Close mean that Claude can change data?*
Only if the user allows it, because writing is an optional capability. During setup, the user can permit only safe writes, such as creating a lead, or full writes, such as editing or deleting.

*Which search tools does the server list?*
There are four. Two name a type of data: `activity_search` and `lead_search`. The other two are `perform_search` and `paginate_search`.

*Are there tools outside the fetch, find and search groups?*
Yes, three entries follow none of those naming patterns. They are `org_info`, `org_users` and `mcp.read`.

*Is deleting counted as a safe write?*
No. The listing gives deleting, along with editing, as an example of a full write. A user who allows only safe writes during setup has chosen the level whose example is creating a lead.